# Blameless review: the tags that disappeared from a vault key

**Background.** A team chose to use a key that was already in its Azure Key Vault as the customer-managed encryption key (CMEK) for Claude Platform. Claude permits this when the key is one of the supported types. The key carried two tags of the team's own, `owner=search` and `env=prod`.

**What happened.** An Organization Admin opened **Encryption keys** in the Claude Console, clicked **Add key**, typed a **Display name**, selected **Azure Key Vault**, clicked **Continue**, filled in the key details, and clicked **Add**. Clicking **Verify** next to the key produced **Connection failed** rather than **Connected**. The key had no organization tag, and verification doesn't pass without `anthropic-org-<ORGANIZATION_UUID>=true`, where the placeholder is the Anthropic organization ID in lowercase.

An engineer then ran `az keyvault key set-attributes` in Cloud Shell with only the Anthropic tag listed. Both team tags were gone afterward.

**Why.** The command doesn't append. Whatever is passed in `--tags` replaces the tags on the key's current version.

**Repair.** The engineer ran it again with every tag written out as `name=value`:

```bash
az keyvault key set-attributes \
  --vault-name <your-vault-name> \
  --name <your-key-name> \
  --ops wrapKey unwrapKey \
  --tags anthropic-org-<ORGANIZATION_UUID>=true owner=search env=prod
```

**Changes to the team's procedure.**

- Record a key's tags before running the command, and repeat the ones worth keeping.
- Expect `--ops wrapKey unwrapKey` to limit the key to those two operations.
- Treat tagging as a substitute for key creation only. Creating Anthropic's service principal and assigning it a role on the key are still required.
- Click **Verify** again and look for **Connected**.